**Q: What do prompt caching, streaming and thinking display have in common? I keep seeing them grouped together for Claude API speed work.**

All three are request and display settings, and they share a goal: shorten the wait, or shorten the part of it that a person actually sees, while leaving what the model can do unchanged. That sets them apart from the other two kinds of latency lever. Loop and output changes alter what the model sees or writes, and tradeoffs such as lower effort or a different model give up dollars, capability or answers for seconds.

Because of that goal, these settings are the first to test when nothing else dictates the order. Leaving capability intact is the aim rather than a guarantee, so run your quality eval on them too.